The Anthropic SDKs ship with automatic retry behavior for Claude API calls. A response with status 429, or any 5xx status, is retried using exponential backoff, in which the wait grows between attempts. The number of retries defaults to `max_retries=2`. This mechanism has a limit: a 429 caused by reaching the usage tier's monthly spend cap lasts until access resumes, so the SDK's retries fail against it.